**Q: We're about to share a Slack channel with a partner company. Will Claude still answer there, and do we have to redo its access bundles?**

Claude Tag gained support for Slack Connect channels, meaning channels shared with another organization, in the Claude Code 2.1.300 release of October 14, 2026. It is off by default: an Owner or a Claude Tag admin has to let Claude in Slack answer in those channels.

The bundles don't need redoing. The same release changed access bundles that an admin attached to a Slack channel so that they keep applying once the channel becomes a Slack Connect channel. You don't need to remove and re-attach them after sharing.